# Fix, wait or watch: choosing the next step after a marketplace validation

The Plugins API gives Claude Enterprise administrators two validation endpoints: `validate_repository` for a public GitHub repository and `validate_archive` for an uploaded `.zip` of the marketplace directory. Three kinds of outcome call for different next steps.

**Fix the request** when it fails with one of these statuses.

| Outcome | Likely causes | Action |
| --- | --- | --- |
| `400` from `validate_repository` | `repository_url` missing, over 2,048 characters, holding credentials, or not shaped as `https://github.com/{owner}/{repo}`; an extra field; a body that is not a JSON object | Correct it. `.git` is accepted. `/tree/main`, other hosts and ports besides 443 or 80 are not. |
| `400` from `validate_archive` | Not `multipart/form-data`; `archive` missing, repeated or lacking a file name; another form field | Send one named file part. |
| `413` from `validate_archive` | The part or the declared body length is above 32 MB | Shrink the archive or validate by URL. |

**Wait and resend** when the report carries a transient code, since the same request might succeed later:

- `marketplace_host_rate_limited`
- `marketplace_host_server_error`
- `marketplace_host_timeout`
- `marketplace_host_unreachable`
- `marketplace_repo_access_denied`
- `marketplace_sync_transient_fetch_budget_exhausted`
- `marketplace_validate_network_error`
- `marketplace_validate_deadline_exceeded` (usually transient, not always)

**Watch the synchronization** when the report shows no errors. Validation skips the content scan and covers just the opening checks of a synchronization, so a plugin can still fail or be skipped. With content scanning on, files that the scan cannot check have two possible results. An update to an existing plugin is skipped if the synchronization finds the problem, which leaves the served version in place. A plugin that is new to the marketplace is stored, but its `errored` scan keeps it from members.